A developer looking for a place to put MCP (Model Context Protocol) server credentials in a Claude Managed Agents agent definition should look at the session instead. The agent names the server and its URL through `mcp_servers` on `client.beta.agents.create`, without authentication. Credentials for that URL are kept in a vault, and the vault is attached when a session starts. The TypeScript SDK parameter for this, on the beta `client.beta.sessions.create` call, is `vault_ids`, an array that can list one vault or several.

```typescript
const session = await client.beta.sessions.create({
  agent: agent.id, // this agent declares the server in mcp_servers
  environment_id: environment.id,
  async_tools: { type: "enabled" },
  vault_ids: [vault.id],
});
```